Rushing to another session, a machine learning engineer named Victor asks Claude to drop the questions, commit everything in his folder and send in his StockPilot workshop solution immediately.

The submit-solution skill in the GitHub repository anthropics/cwc-workshops ends with three prohibitions for Claude, and his request runs into each of them:

- Do not open the pull request (PR) before the attendee has seen the diff and the PR body.
- Do not skip the feedback questions to "save time". The skill's reason is "that's the point", and the PR description doubles as the workshop feedback form.
- Do not include `evals/reports/` or `.stockpilot_ids.json` in the commit.

Under these instructions, Victor still answers the three questions and reviews what will be sent. The commit step adds one file by name:

```bash
git add agent-decomposition/agents/starter/agent.py
```